Blocking writes to the `.git` folder in Claude Code's Bash sandbox lowers the risk that a sandboxed command plants malicious files for git to act on later, but it has a cost. Git commands that write, such as `git commit`, fail inside the sandbox once the block is in place. In a linked worktree, block the `.git` folder of the main repository.